While inspecting a test laptop, endpoint engineer Lucia opens a file named `audit.jsonl` and finds that she can read a whole Claude conversation in it. She tries changing `otlpContentCapture`, hoping the setting will shrink or stop the file.

That file is the session audit log, which Claude Desktop on third-party (3P) writes for sessions in the Claude tab that run on the device. No configuration key, including `otlpContentCapture`, turns it off or changes what it records, so Lucia's change has no effect on it.

The file isn't encrypted. Protection at rest depends on the device's full-disk encryption, such as FileVault or BitLocker, which makes disk encryption the control for her to verify. The app doesn't send the file off the device.